**Using usage history to make better use of rate limit capacity**

An organization on Claude Platform has an allocated capacity, set by its rate limits, and how far that capacity goes depends on how prompts are written and whether features such as prompt caching are used well. Improving either one starts with knowing what was consumed.

There are three ways to see that history.

The first is the Claude Console. Its Usage page at `platform.claude.com/spending/api-usage` and Cost page at `platform.claude.com/spending/cost` display usage and spend for a person to read.

The second is an API. The Usage and Cost API, a legacy API supported for Claude Console organizations, returns similar organization-level data in granular form to a program, which permits analysis that goes deeper than the Console. Its token counts are precise, so a team need not trust only the numbers it collected from individual responses. With that data a team can tune caching or a specific prompt, measure whether a change improved the product, monitor performance and raise alerts. The same data lets finance and accounting staff reconcile their records with Anthropic billing. A team writing a fresh integration should pick the Usage and Cost Analytics API instead. It is in beta, and it can group and filter by more dimensions. Existing integrations on the legacy API can be migrated to it.

The third is a partner integration, which needs no custom code. Grafana Cloud is agentless and comes with out-of-the-box dashboards and alerts. Datadog supplies LLM Observability with automatic tracing and monitoring. Honeycomb supports advanced querying and visualization through OpenTelemetry.